**Error codes of List Skills**

`claude_code_key_creator_not_member` and `organization_on_hold` are the two error codes listed for the Claude API's beta List Skills endpoint (`GET /v1/skills`). Each is returned with HTTP status 400. The code is the value of `error.details.error_code` in the response body. These two come in addition to the general HTTP errors, which any method of the Claude API can also return.